`./scripts/test` is the script that runs the tests of the Anthropic SDK for Rust, in the GitHub repository anthropics/anthropic-sdk-rust. Although the SDK is a Rust project, its contributing guide states that the tests need Node.js, so a contributor has to have it installed in order to run them.

```sh
./scripts/test
```